The head of support at a hotel booking company wants to know what a starter chat project includes before asking engineers to try it. He wonders whether his team could see which documents an answer draws on, and whether it notices a customer's mood.

Anthropic's Claude Customer Support Agent, a quickstart in the anthropics/claude-quickstarts repository on GitHub, lists six key features in its README:

- AI-powered chat using Anthropic's Claude model
- Amazon Bedrock integration for contextual knowledge retrieval
- Real-time display of thinking and debug information
- Knowledge base source visualization
- User mood detection and appropriate agent redirection
- A highly customizable UI built with shadcn/ui components

Two of these speak directly to his questions: knowledge base source visualization covers the documents, and mood detection with agent redirection covers the customer's mood. The shadcn/ui components let the engineers change how the interface looks.